Canvas-design, a skill in Anthropic's anthropics/skills repository for making art in .pdf and .png form, limits what Claude should do during its refinement pass. Claude is to avoid adding more graphics. It is to refine what has already been created and make it extremely crisp, respecting entirely the principles of minimalism and the design philosophy, the aesthetic statement written in the skill's first step. Rather than adding a fun filter or refactoring a font, Claude is to consider how to make the existing composition more cohesive with the art.